**Finding out which context edits Claude's API applied to a request**

To learn whether tool uses or thinking turns were cleared while a call to the beta Messages API (`POST /v1/messages`) was processed, look in the response. A clearing of tool uses shows up as an entry of type `"clear_tool_uses_20250919"`, and a clearing of thinking shows up as an entry of type `"clear_thinking_20251015"`. Both kinds sit together in one list of applied context management edits, the array `context_management.applied_edits`.